# Design note: moving a repository agent from Claude Fable 5 to Claude Fable 5.1

Prompts written for Claude Fable 5 should perform well on Claude Fable 5.1 unchanged. This note records four adjustments for an agent that reads, searches and modifies code.

**Tool inventory.** The safety classifiers on Claude Fable 5.1 block harmless requests less often than those on Claude Fable 5 did at launch, and vulnerability finding in source code is permitted work. Mistaken blocks still happen and show up as `stop_reason: "refusal"`. One known trigger is base64-encoded data arriving in the model's context from a tool. Decision: remove tools that return base64, which is the recommended fix.

**Search behavior.** At `low` effort Claude Fable 5.1 leans on memory more than its predecessor. Decision: the system prompt says that names which are unfamiliar, or which come from fast-changing areas such as AI models and developer tools, must be searched before answering. At least one query uses the name exactly as the user typed it. Partial familiarity is no excuse to skip this, since it is what lends a stale answer its authority.

**Discoveries during work.** Decision: the prompt tells the model to leave existing bugs, performance concerns and unmentioned behavior untouched unless the requested behavior cannot work without changing them, and to list them as follow-ups in its summary.

**Ambiguous tickets.** Decision: the model implements the reading that the wording and nearby code most directly support, states the assumption in its summary, and does not also build the other readings.